`voyage-4-nano` is an open-weight text embedding model from Voyage AI, released under the Apache 2.0 license. You download it from Hugging Face and run it yourself; the Atlas Embedding and Reranking API does not offer it. Its context length is 32,000 tokens. The default embedding dimension is 2048, whereas `voyage-4-large`, `voyage-4`, `voyage-4-lite`, and `voyage-code-4` default to 1024. It also supports 256, 512, and 1024 dimensions.